**What code can expect on any organization-level Compliance API activity**

A parser for `GET /v1/compliance/activities` can handle many organization events with one shared set of fields, whether the event is `org_creation_blocked`, `org_data_export_started`, `org_data_residency_updated`, `org_deletion_requested` or `org_directory_resync_started`. Each of these includes an APIActor, UserActor, UnauthenticatedUserActor or one of nine other actor kinds in its `actor` field. The parser should allow for the absence of `type`, `id`, `created_at`, `organization_id` and `organization_uuid`, which are all optional, and for null in the last two.